**The refresh that fails in every session**

Ingrid, a researcher, spends weeks on a ship with no route to her group's git server. She notices that a background refresh of her plugin catalog fails in each Claude Code session, and she worries that the failures will wipe out her local copy.

The repetition comes from auto-update on her marketplace, the catalog Claude Code installs plugins from. For a marketplace with auto-update on, Claude Code checks the git host for new commits in the background once each session. If that check can't reach the host, it tries to clone the marketplace again. Offline, the clone fails as well, and the next session repeats the cycle.

Her existing checkout of the marketplace stays in place through these failures. To skip the re-clone attempt, she can set `CLAUDE_CODE_PLUGIN_KEEP_MARKETPLACE_ON_FAILURE=1`, which applies to a checkout that already contains `.claude-plugin/marketplace.json`.